Someone working in Claude who wants a managed PostgreSQL database, a managed Kafka or OpenSearch service, or managed ClickHouse can look in the Claude plugin marketplace on claude.com. One plugin listed there handles deployment of those four services, along with other databases, streaming and apps. That plugin is called Aiven, and the deployments it makes go through Aiven.